A script that logs failures may want a single unquoted string from the error response instead of the whole thing. The Anthropic CLI (`ant`) allows this for Claude API errors: pick the field with a GJSON path, then add `-r`, which unquotes such a string as of version 2.7.0. The flag that takes the path is `--transform-error`, the error-side counterpart of `--transform`. Likewise, `--format-error` is the counterpart of `--format`.

```
ant <resource> <action> --transform-error <path> -r
```